A Model Context Protocol (MCP) server on version 2026-07-28 can advertise project files through the URI template `file:///{path}`, indicate that more templates may follow, and let any client or intermediary cache the answer, with a freshness hint of one hour:

```json
{"resultType": "complete", "resourceTemplates": [{"uriTemplate": "file:///{path}", "name": "Project Files", "title": "📁 Project Files", "description": "Access files in the project directory", "mimeType": "application/octet-stream", "icons": [{"src": "https://example.com/folder-icon.png", "mimeType": "image/png", "sizes": ["48x48"]}]}], "nextCursor": "next-page-cursor", "ttlMs": 3600000, "cacheScope": "public"}
```

Returned for `resources/templates/list`, this object is a `ListResourceTemplatesResult`.